A plumber's reminders keep coming back with questions: which job, how much, where to pay. His last email also asked the customer both to pay and to phone him, and the customer did neither.

Reminders written under the invoice-chase skill, from Anthropic's Small Business plugin, follow a fixed body structure whether the tone is Gentle, Neutral or Firm. Every one includes five things:

- the invoice number or numbers
- the total amount due
- the original due date
- the days overdue
- a payment link or payment instructions

Those items answer the questions his customers were sending back. The skill also limits what a reminder asks for: "One call to action per email. Never two." An email asking for both a payment and a phone call would break that rule, so only one request stays.